**Onboarding Checklist: A Go and Java Team Joining Claude Models on Google Cloud (Google managed)**

Welcome aboard. Our services reach Claude through Claude Models on Google Cloud (Google managed). Google Cloud has two Claude offerings, and this is the one that Google itself operates within Agent Platform. Calls to it are made with the Anthropic SDK or with cURL. Work through these items on your first day.

1. **Confirm the project.** It has to be a Google Cloud project that can use Agent Platform.

2. **Install the gcloud CLI.** Local development needs it on your machine.

3. **Go engineers: fetch two packages.** Get the base SDK and its `vertex` package, which provides `vertex.WithGoogleAuth()`:

   ```bash
   go get github.com/anthropics/anthropic-sdk-go/v2
   go get github.com/anthropics/anthropic-sdk-go/v2/vertex
   ```

4. **Java engineers: declare two artifacts.** Java support comes through `VertexBackend`. With Gradle, add both lines:

   ```kotlin
   implementation("com.anthropic:anthropic-java:3.27.0")
   implementation("com.anthropic:anthropic-java-vertex:3.27.0")
   ```

   Maven builds list the same pair as dependencies: group ID `com.anthropic`, artifact IDs `anthropic-java` and `anthropic-java-vertex`, each at version `3.27.0`.

5. **Leave the `ant` CLI out of your workflow here.** It has no support for Claude Models on Google Cloud (Google managed). When you want to try a request from a terminal, write it with cURL, or run a short program built on the Go or Java SDK.

Before marking step 3 or 4 complete, check that both entries are present, since each language pairs a core package with a second one for this platform.